**List Users (Claude API, beta)**

List Users is a Claude API endpoint that returns the members of an organization. It is called with `GET /v1/organizations/users` and belongs to the beta organization part of the API reference. Each member comes back as a user object with an ID, name, email address, organization role and the time the person joined. The result is delivered in pages rather than as one complete list, and it can be narrowed by email or by role.